**Troubleshooting questions after upgrading to Claude Code 2.1.257**

**Why does `fable` still give me Fable 5?**
This happens in Claude apps gateway sessions. Version 2.1.257 left the `fable` and `best` aliases pointing at Fable 5 there for the time being, since gateways not yet configured for Claude Fable 5.1 reject that model. Choose Fable 5.1 in `/model` to use it.

**My project file sets `defaultMode: "bypassPermissions"`. Why has it stopped working?**
The value is now ignored in `.claude/settings.json` and `.claude/settings.local.json`, like `"auto"`. Move it to user or managed settings, or pass `--permission-mode`.

**Why was my network share refused as an extra directory?**
UNC shares and `/net/<host>` automounts are network paths, and `--add-dir`, `/add-dir` and `additionalDirectories` now turn them down with a message before touching them. On Windows, use a mapped drive letter.

**The arrow keys no longer browse my `/btw` history. What replaced them?**
Browsing moved from `←`/`→` to `Shift+←`/`Shift+→`. The `[` and `]` keys do the same job. Either pair steps through your recent side questions and back to the live answer.

**Does `/code-review --comment` still reject GitLab?**
It does not. The command used to report the target as unsupported, and from 2.1.257 it posts findings on GitLab merge requests by way of `glab mr note`.